# What happens to a workspace when a self-hosted session ends

A Claude Code self-hosted environment, in public beta on Team and Enterprise plans, runs cloud sessions through a runner process on your own Linux or macOS host. The runner spawns Claude Code as a child process and cleans up afterward. The workspace is not durable storage: once a session ends, the runner can remove the checkout path, move it, or leave it where it is.

The `post-session` lifecycle hook occupies the gap between two events. The Claude Code child has already exited, and the runner has not yet torn the workspace down. Operators typically use that window to push a snapshot branch of uncommitted changes, to archive logs, or to send a session-ended event to their own systems.

For uncommitted work, this window is the only chance, because uncommitted tracked changes survive under neither capacity setting. With `--capacity` above one, the runner deletes the per-session worktrees right after the hook returns. With `--capacity 1`, the runner reuses a canonical clone, and that clone is hard-reset or cloned again when the next session starts. The second case loses the changes later than the first, but loses them all the same.

The hook has a limit of its own. It fires when a session that spawned a child process ends, and it cannot fire when the runner itself terminates abruptly, as in a VM preemption or a power loss. Protection against those events has to come from inside the session: a Claude Code `PostToolUse` hook can take snapshots periodically. Claude Code hooks run within the session, whereas lifecycle hooks such as `post-session` run on the runner, around it.